**Decision guide: an agent scored poorly, so what is to blame?**

A low score in an agentic eval may say little about the model. The audit checklist in Anthropic's eval-audit-and-sweep skill (from the "Picking the Right Model" workshop) contains checks that help locate the cause.

**Is there a transcript to read?** If not, address that. The checklist calls saving full per-task trajectories, meaning every message, tool call, tool result and error, the single highest-leverage habit for making an eval debuggable. The transcript shows whether a surprising result is a fact about the model or a bug in the eval. Saving the grader's inputs and outputs alongside pass/fail lets failures be spot-checked without re-running.

**Does the task fail for every model?** Check the environment for uninstalled dependencies, absent documentation, unreachable services or unpopulated fixtures. A missing package or uncommitted fixture file means the environment is being measured, unless the obstacle is a deliberate part of the task.

**Does the answer end abruptly?** Set the longest prompt and the longest plausible correct answer against the context window and output-token cap. Truncation is easy to mistake for the model choosing to stop, and it is especially common when a trajectory grows over many turns.

**Do failures cluster on one model or one time of day?** See whether the harness retries rate-limit and overloaded responses. Without retries, these transient errors appear as spurious failures. The retry count belongs in each trial's record so that retries can be left out of latency metrics.

**Could the scaffold be the limit?** The scaffold is the tooling and control code the agent runs in. A missing tool, a step or turn budget that is too tight, a retry policy that gives up early, or a prompt template that drops context can each resemble a capability gap. Where practical, vary the scaffold with the model fixed, or the reverse.